When an organization on a Claude Team or Enterprise plan wants Medicare Part B coverage search added for its team, an Owner handles it from the admin side. The Owner opens Admin settings, goes to Connectors and clicks "Browse connectors". After selecting "CMS Coverage", the Owner finishes with the "Add to your team" button. That sequence is the organization-level setup for the CMS Coverage connector.